**Moving a browser agent off a laptop**

Hiro prototyped a Claude web agent using his everyday browser profile, signed in to his email. For production he plans a single container holding the browser, the Python process, the API key and a shared work folder.

The Anthropic Python SDK's browser toolset calls for a different layout, because visited pages steer the model's actions and can try to pull files off the host. The browser should be isolated in one container or VM per session, with:

- a fresh profile and no credentials;
- no mounts beyond the upload roots (the folders uploads may come from) and the download directory;
- no filesystem shared with other tools the model can call.

The model loop, the toolset object and the API key all stay outside that container. Hiro splits his design accordingly, and this isolation should be in place before the driver runs against anything but a throwaway profile.